Run refusals on a self-hosted Claude Managed Agents server come from dependencies that a scheduled deployment (an agent run at set times) lacks. In one case, a deployment created with a person's sign-in needs a subagent, skill, or memory store belonging to someone else; the server saves it, then refuses each run. In the other, something the schedule uses, a vault for example, is archived or missing; the server refuses that run and also pauses the schedule.